**Worked example: a founder with no regular attorney sets up privacy-legal**

Suppose a founder in the US, with no in-house or outside attorney to consult, runs the `cold-start-interview` skill of the privacy-legal plugin from Anthropic's claude-for-legal repository.

*Picking a role.* The skill asks who will use the plugin day to day. Option 1 is for attorneys, paralegals and privacy ops staff under attorney oversight. Option 2 is for non-lawyers who have attorney access, and it lists a non-lawyer in the data protection officer's office, a privacy program manager, and a founder with an attorney to consult. This founder has none, so option 3 applies: non-lawyer without regular attorney access.

*The one-time notice.* For options 2 and 3, Claude is instructed to say once that every feature remains usable, namely triage, data processing agreement (DPA) review, privacy impact assessments, data subject access request (DSAR) responses, regulatory gap analysis and policy monitoring. The founder is told to expect findings and questions to ask before signing, framed as research for attorney review, in place of a "cleared to sign" verdict.

*The pauses.* The notice explains that signing a DPA, sending a DSAR response, giving breach notification, or submitting a data protection impact assessment to a regulator will each bring a stop. The plugin will ask about attorney review and prepare a short brief to speed up that conversation.

*The addition for option 3.* The skill calls the professional regulator's referral service the fastest starting point for finding a licensed professional, which for this founder means the state bar. Its list also names the SRA or Bar Standards Board in England & Wales, the Law Society in Scotland, Northern Ireland, Ireland, Canada or Australia, and the local equivalent elsewhere; many offer free or low-cost initial consultations. Small businesses are pointed to local law school clinics and SCORE mentors, and individuals to legal aid organizations.